**Does Anthropic have an ISO credential for information security?**

*Question:* Hi all! I keep mixing up the ISO numbers. I know there's one that deals with information security in general, and I'd love to know if Anthropic has it for Claude for Work. Which number is it, and which year's version?

*Answer:* The one you mean is ISO 27001, and Anthropic maintains the 2022 edition, written ISO 27001:2022. It covers Information Security Management. Anthropic lists this credential for its commercial products, such as Claude for Work and the Anthropic API.

Since the numbers get mixed up easily, note that Anthropic maintains a second ISO credential for those products, ISO/IEC 42001:2023, whose subject is AI Management Systems. For Information Security Management, cite ISO 27001:2022.